**`allowManagedHooksOnly` and command-sourced plugins**

Setting `allowManagedHooksOnly` in Claude Code managed settings also affects plugins with a `command` source, meaning plugins produced by a marketplace-declared command. When `disableCommandPluginSources` is unset, `allowManagedHooksOnly` alone has the same effect as that setting: Claude Code refuses to run the command, and the install or update stops with `Command-sourced plugins are disabled by your organization's managed settings`.